**Q: The initiating-coverage skill computes every peer multiple on both a trailing and a forward basis, P/E included, yes?**

Not P/E, which is calculated on a forward basis only. The Task 3 valuation workflow of the initiating-coverage skill, in Anthropic's financial-services repository, calculates five multiples per peer. The two enterprise value (EV) ratios appear in both LTM (Last Twelve Months) and NTM (Next Twelve Months) versions, while price-to-earnings appears once:

```
EV/Revenue (LTM) = Enterprise Value / LTM Revenue
EV/Revenue (NTM) = Enterprise Value / NTM Revenue (est.)
EV/EBITDA (LTM) = Enterprise Value / LTM EBITDA
EV/EBITDA (NTM) = Enterprise Value / NTM EBITDA (est.)
P/E (NTM) = Market Cap / NTM Net Income (est.)
```

P/E is also the only one of the five whose numerator is market cap rather than enterprise value.